Clicking through settings rather than writing code suits the admin of a small museum audio-guide company, who needs to attach a bucket that one museum will hold.

The Claude Console handles this for Enterprise Frontier Safeguards (EFS) on Claude Platform. An Organization Admin follows these steps:

1. Open the Data retention page (https://platform.claude.com/data-controls/retention) with **Organization** selected at the top.
2. Under **Storage destinations**, follow **Connect storage**.
3. Select **Use this storage destination exclusively for one of your customers**, then the museum's user profile.

If that checkbox doesn't appear, the admin cancels and registers the bucket with the Admin API instead. Continuing without it is unsafe: the user profile can't be added later, and a bucket that lacks one can end up with other customers' data. During the beta, the admin talks to the Anthropic account team before attaching the bucket.